**`settingSources` omitted on `query()` in the Claude Agent SDK**

`settingSources` is the Claude Agent SDK option that controls which filesystem settings a `query()` call loads. Leaving it out does not produce a blank configuration. The SDK loads all three levels of filesystem settings, which are user, project, and local, and this is the same behavior as the Claude Code CLI. The following TypeScript call sets no `settingSources`, so it picks up all three levels:

```typescript
import { query } from "@anthropic-ai/claude-agent-sdk";

const result = query({ prompt: "Hello" });
```